CourtListener is a plugin in the Claude marketplace that connects Claude to the legal research platform of the same name, which belongs to the Free Law Project. Its listing sums up the purpose in one line: "Legal research across millions of court records." The listing page carries an "Add to Claude" link, and it names U.S. court opinions and PACER dockets among the records that Claude can reach through the connection.